On a self-hosted Claude Managed Agents server, a scheduled deployment is the built-in way to have an agent run at set times without anyone starting it. Each time the schedule comes due, the server opens a new session for that run. The feature fits work that repeats, a nightly report being the typical case, and it saves you from maintaining a scheduler of your own. One configuration rules it out: scheduled deployments aren't available on a server where your own authorization service replaces the built-in roles.